A parts catalog app on the Claude API validates serial numbers with regular expressions copied from its web forms into tool schemas. With strict mode on (`strict: true`), the requests are rejected, and two different messages appear. In both, `...` stands for text that varies.

`Unsupported regex feature in pattern field: ...` means a strict tool's `pattern` uses something strict mode can't compile. Examples are a backreference, a word boundary, or a large `{n,m}` range. The fix is to simplify the pattern.

`Invalid regex in pattern field: ...` means the `pattern` contains a lookahead, a lookbehind, or a syntax error. Remove any lookahead or lookbehind, and correct any syntax mistakes.

In the catalog, a serial rule wrapped in word boundaries would produce the first message, while a rule using a lookahead to require a digit would produce the second.